Who is responsible for remembering a conversation with Claude? The calling application is, in both ways of using the Messages API. Under the default stateless behavior, the application sends the entire history in `messages` with each request. To cut later requests down to just the new messages, a developer can let the API keep the conversation through message threads, which are in beta. That option doesn't remove the need for a complete local copy, because threads are short-lived and work on a best-effort basis.